Renaming a repository from `plantpal` to `leafling` seemed harmless to the makers of a houseplant-care app. They updated the address in their session code, but the agent's instructions still say to look in `/workspace/plantpal`, and the files now land elsewhere.

In Claude Managed Agents (beta), a `github_repository` resource clones into `/workspace/<repo-name>` by default, so the new URL produces `/workspace/leafling`. The optional `mount_path` field picks the directory explicitly, which keeps the location stable whatever the repository is called. The value is a directory under `/workspace`. In Python:

```python
resources = [
    {
        "type": "github_repository",
        "url": "https://github.com/org/leafling",
        "mount_path": "/workspace/repo",
        "authorization_token": "ghp_your_github_token",
    },
]
```

The team changes the instructions once to `/workspace/repo`. Java and PHP spell the field `mountPath`; C# and Go spell it `MountPath`.